A script that inventories an organization's Developer API keys on Claude Platform sees only a partly hidden hint for each secret, never the secret itself. It can still learn useful things, for example that a disabled key has the `status` `"inactive"` and a deleted key has `"archived"`. Organization admins build this kind of automation on the Admin API, using key management endpoints such as List API Keys and Retrieve API Key.